"Cache probe" is the name for a throwaway test script that answers one question about a Claude API integration: does prompt caching work for this project's requests? It is written for the project's own stack and is meant for cases where no usage history exists to inspect. The method is to pick one representative request, send it twice with identical bytes, and compare the usage reported on the two responses. Both calls are billed and may execute the project's tools, so the script is run only with approval, and against a scratch environment when those tools mutate state.